**Will it understand clause 7.2(b)(iii)?**

Before trying an AI tool on a lease, a junior associate wonders whether it can cope with nested clause numbers, capitalized terms that carry special meanings, and lines such as "subject to Section 9." She had planned to explain the document's layout in every prompt.

Claude for Word, the Word add-in for Pro, Max, Team, and Enterprise plans, already recognizes common document patterns. These include multi-level legal numbering, defined terms, cross-references, and standard contract structures. She can ask about a clause or a defined term directly and follow the clickable citation to the passage.

Recognition of structure does not replace her review. Users should verify that the outputs of Claude for Word match their specific requirements and their firm's standard positions, so she compares each result with what her firm normally accepts before relying on it.